Pointing an Anthropic spend limit at one member requires that member's tagged ID, given as `user_id` inside a `user` block. A workspace is targeted with its tagged ID, given as `workspace_id` inside a `workspace` block. For the organization there is an `organization` block, which has no attributes listed. All three blocks are optional and are nested under `scope` in the `anthropic_beta_spend_limit` resource of the Anthropic Terraform provider.